Per-session configuration overrides arrived in Claude Managed Agents on June 30, 2026. At session creation, a developer passed `agent` with `type: "agent_with_overrides"` to replace any of five things: the model, the system prompt, the tools, the MCP servers, or the skills. The replacement applied to that single session only, and the agent itself kept its existing configuration.